# Why a green test suite can't verify HIPAA coverage on the Claude API

Suppose a team in a HIPAA-enabled organization proposes an automated check: send one request per Claude API feature, and mark every feature that doesn't fail as safe for protected health information (PHI). The failing results of that test are informative, but the passing results are not.

A failure looks like this `400` response:

```json
{
  "type": "error",
  "error": {
    "type": "invalid_request_error",
    "message": "The requested features are not available for HIPAA-configured organizations: code_execution."
  }
}
```

The response means that the request included features that aren't eligible under HIPAA readiness, and the message names the ones that the API refused. Here the feature is `code_execution`. Two responses are appropriate. The team can drop the named feature and retry. If the workload needs the feature and doesn't require HIPAA readiness, the team can run it in a separate organization.

A pass tells the team only that the API accepted the request. Success isn't proof of coverage, so the error can't be relied on to catch every feature that falls outside the Business Associate Agreement (BAA).

Coverage is established by reading. Start from the signed BAA, then check these before PHI goes through a feature:

| Reference | Question it answers |
|---|---|
| HIPAA Implementation Guide (`trust.anthropic.com/resources`) | Which features are covered, and what are the detailed configuration and compliance requirements? |
| Feature eligibility table | Is this listed feature eligible for HIPAA readiness? |
| PHI handling guidelines | Does this feature restrict where PHI can appear? |